**What can an agent actually do out of the box in Claude Managed Agents? Do I have to write every tool myself?**

You don't have to build the basics. Claude Managed Agents, Anthropic's pre-built agent harness that runs in managed infrastructure (currently in beta), gives Claude built-in tools in four categories. Bash executes shell commands inside the sandbox where the session runs. File operations cover reading, writing, editing, globbing and grepping files in that sandbox. Web search and fetch lets Claude search the web and pull content from URLs. The fourth category, MCP servers, links the agent to external tool providers. You choose tools and MCP servers as part of the agent definition, alongside the model, system prompt and skills.